Drivers using a car-maintenance app on iOS 27 chat with Claude about one vehicle across many turns, so the same service history travels with every question. The developer has opened a ticket titled "switch on reuse of repeated context" and cannot find the setting anywhere in the Swift code.

No such setting exists, and none is needed. The feature is prompt caching, and Claude for Foundation Models, the beta Swift package that offers Claude through Apple's Foundation Models framework, applies it automatically. An ordinary setup already gets it:

```swift
let model = ClaudeLanguageModel(name: .sonnet5, auth: auth)
let session = LanguageModelSession(model: model, tools: [])
let response = try await session.respond(to: prompt)
```

Here `auth` holds the app's authentication mode and `prompt` holds the driver's question. The automatic behavior has a limit: the app cannot configure the cache TTL (how long cached content lasts) or the placement of cache breakpoints.